A Lyon co-working space has a members' portal whose assistant should answer only in French. The developer's workaround appends "(réponds en français)" to each user message before sending it.

With the Anthropic Python SDK, the instruction belongs in the `system` parameter of the Messages API call:

```python
import anthropic

client = anthropic.Anthropic()

message = client.messages.create(
    model="claude-opus-5-6",
    max_tokens=1024,
    system="Always respond in French, regardless of the language the user writes in.",
    messages=[{"role": "user", "content": "How do I reset my password?"}],
)

print(message.content)
```

Here the member asks in English, and the system prompt tells Claude Opus 5.6 to reply in French anyway. The system prompt is the most reliable place for a language instruction because it stays stable across every turn of a conversation. The code that edits each user message can be removed.